`maxmemory-policy noeviction` is the Redis setting to apply before running the Claude Agent SDK for Python's Redis reference session store (`RedisSessionStore`) in production; a dedicated DB is the alternative. The reason is that eviction silently drops session data. The adapter's lists are also unbounded, so if you need a time-to-live (TTL), implement it with `EXPIRE` in a subclass. The adapter is reference code that you copy into your project, not maintained production code.